**Fixing a dice tool without wrecking ongoing campaigns**

A tabletop role-playing app has Claude act as game master, and a single campaign can be one conversation lasting many sessions. During the migration to Claude Sonnet 5.6, the developer removes `nullable` from the schema of a dice-rolling tool, because with strict tool use Claude Sonnet 5.6 returns a 400 error for most keywords outside JSON Schema. The plan is to deploy the corrected tool everywhere at once.

That plan has a catch. When a thinking block is sent back, the API checks that the system prompt, tools, and messages before it haven't changed. A corrected tool definition is a change, and on Claude Sonnet 5.6 a Messages API request that fails the check returns the "bound to a different conversation" 400 error by default. Any migration fix that changes tools should be applied in new conversations, so the corrected dice tool ships with new campaigns.